`tool_result` blocks have room for one `browser_state` block at most. `browser_state` is the tab report of the Claude API's browser use tool (`browser_toolset_20260801`), and it is allowed only on a result that answers a call to one of that toolset's members, such as `navigate` or `list_tabs`. A result with `is_error: true` must never include it. When your application has no tab state to report, it says so by omitting the block.